The `max_tokens` limit on output deserves a second look whenever Claude Opus 4.7 is set to `xhigh` or `max` effort. Effort (`output_config.effort` in the Messages API) controls how many tokens the model spends, and at these two levels the limit should be large enough for the model to think and act across subagents and tool calls. A reasonable default is 64k tokens as a first value, which is then tuned for the workload.